**Issuing and reviewing organization invites from TypeScript**

To issue an invite to an organization through the Claude API, code sends a POST to /v1/organizations/invites and gets back an `OrganizationInvite`. In the Anthropic TypeScript SDK that request is `client.organization.invites.create`. Reviewing the invites that exist is a GET on the identical path, answered with an `OrganizationInvitesPage`, and the SDK name for it is `client.organization.invites.list`. A params object is the only argument in either case.

```
// POST /v1/organizations/invites
client.organization.invites.create({ ...params })

// GET /v1/organizations/invites
client.organization.invites.list({ ...params })
```